**Q: Two skills touch the same Quality Register row. How does root-cause-capa avoid wiping out what `ncr-writeup` put there?**

In Claude for Manufacturing, `ncr-writeup` writes the Quality Register row for an NCR (nonconformance report), keyed `<site>_<ncr_ref>`. The root-cause-capa skill has Claude read that row first and carry forward every field it does not own. The escape clock, containment and recurrence belong to `ncr-writeup`, and blanking them on a rewrite is how a register loses the one deadline that matters.

Root-cause-capa adds only what the investigation knows: the step reached in the 8D corrective action report, the leading cause labelled as a candidate, the supplier-caused flag, and the effectiveness-check date once one is committed. If the NCR was written elsewhere and no row exists, Claude creates it from the NCR the skill was handed.